**A teammate says to delete and re-add the connector whenever tunnel sign-in fails. Good advice?**

*We use an MCP tunnel in Claude Enterprise. I logged in and granted access, but claude.ai never showed the connector as connected.*

Diagnose before you delete. When the connector doesn't show as connected after sign-in and approval, the next step is to find your symptom in the sign-in troubleshooting entries for Claude Enterprise MCP tunnels.

Removal has a cost: after an Owner removes a connector, each member has to connect again. It is the right fix when a **Tunnel OAuth configuration** value is wrong, because those values can't be changed once the connector is added, and correcting one means removing the connector and adding it again. Also confirm that your test device could reach the authorization endpoint.